Looking up a desk assignment in Zoom Workspaces works with a plain or admin OAuth scope, `workspace:read:assignment` or its `:admin` form, but setting or removing one is listed as admin-only, through `workspace:write:assignment:admin` and `workspace:delete:assignment:admin`. Hot desk usage for a location likewise has both forms of `workspace:read:usage`. Retrieving a workspace's QR code has just `workspace:read:qr:admin`. These mappings appear in the granular-scopes reference of the Zoom plugin, in Anthropic's knowledge-work-plugins repository.